Forty calls is what all `type: agent` mocks in a Claude Code plugin eval run share when the case keeps the default `max_turns` of 10. The rule in `claude plugin eval` is four calls per allowed turn, pooled across the run's agent mocks rather than granted to each one. A call served from a `.replay/` recording is not free, because it uses up the allowance as well. To see the figure for a case, read its `mock budget` progress line.